An architecture studio's director, Marguerite, wants staff to ask Claude their questions in shared Slack channels, where colleagues can learn from the answers. So far she has relied on a pinned reminder asking people not to message the app privately, and few follow it.

Claude Tag has a control for this: the **Allow direct messages** toggle. It decides whether members can message Claude in a one-to-one DM or in a group DM, which is a Slack direct message among several people. The toggle is on by default, and only an Owner of the Claude organization can change it. With it off, Claude is reachable only in channels. Turning it off also means that no DM from a member without a Claude account bills to the organization. As an Owner, Marguerite changes it from the **Direct messages** row at `claude.ai/admin-settings/claude-tag`.